While drafting an email to her director, a customer success lead copies a projected cancellation rate out of a spreadsheet, decimals and all. She hesitates over whether trimming the digits would make the message less accurate. The statistical-analysis skill in Anthropic's data plugin tells Claude to round numbers appropriately, and it notes that "About 5%" is often more honest than "4.73%". The reason is false precision: a forecast given to two decimal places can imply more certainty than is warranted. The skill's word is "often", and its instruction is to round appropriately, which stops short of saying that every figure should be rounded. For a projection like hers, she could write the rounded figure with "about" in front of it, or use a range, which the skill prefers to a single number.